Empty search results, caused by Claude Sonnet 5 mis-calling its search tool after the conversation had been compacted into a summary, made one triage-agent session cost just $0.82 USD. Anthropic kept that session in its August 24, 2026 results rather than discarding it. The other sessions in the same group average $0.98 USD, against $0.95 USD with the cheap one counted. That group is the mid-session arm, in which an effort change and a new tool arrived at requests 12 and 17.